**When a request body reaches Anthropic**

A body sent by a Claude Tag session through a self-hosted proxy reaches Anthropic's side when the request is relayed GitHub traffic, or when the host is Anthropic's. In the latter case the recipient is Anthropic or the provider that serves the site; `claude.com/docs` and `code.claude.com/docs` are served by a third-party provider. Otherwise, bodies of requests and responses today move straight between proxy and host. That is how the self-hosted Agent Proxy (public beta) works: the check it sends Anthropic to describe each request before forwarding currently leaves bodies out.